# Onboarding memo: one hotel client, two interfaces, Claude Opus 4.8

Welcome to the studio. Your first account is a hotel group that wants two front ends from us: a guest-facing site, and an internal dashboard for room occupancy. We generate both with Claude Opus 4.8, and they need different prompting.

Claude Opus 4.8 has strong design instincts and a consistent default look, called its house style. You can recognize it by these features:

- a warm cream or off-white background, close to `#F4F1EA`
- a terracotta or amber accent
- serif display type such as Georgia, Fraunces or Playfair
- individual words set in italics as accents

The look reads well for hospitality briefs, and for editorial and portfolio work too, so the guest site may keep it. Expect it in slide decks as well as web UIs, including any pitch deck you have the model draft.

The occupancy dashboard is another matter. The house style fits dashboards poorly, and the same goes for dev tools, fintech, healthcare and enterprise apps. It is also persistent. Two methods override it reliably: write a concrete alternative spec, or have the model propose options before it builds anything.

This client has no visual direction for the dashboard yet, so use the second method:

```text
Before building, propose 4 distinct visual directions tailored to this brief (each as: bg hex / accent hex / typeface — one-line rationale). Ask the user to pick one, then implement only that direction.
```

The prompt breaks the default and leaves the choice with the user. It also yields meaningfully different directions from one run to the next, which makes it the approach to use wherever you once leaned on `temperature` for design variety.